**Q: If someone questions a determination later, what record-keeping does Anthropic's prior auth skill ask Claude to have done?**

The Decision & Notification subskill of the Prior Authorization Review skill, in Anthropic's anthropics/healthcare repository, asks for a complete audit trail: "Document everything for defensibility." Three instructions to Claude support that goal. Claude should not skip documenting the decision rationale, should include policy references, and should document confidence and quality metrics.

The final decision record, `waypoints/decision.json`, has matching fields. Its `rationale` object holds `summary`, `supporting_facts` and `policy_basis`. Its `audit` object holds `reviewed_by`, `review_date`, `turnaround_hours`, `confidence` (HIGH, MEDIUM or LOW) and `auto_approved`.